# Questions and Answers on the skill-creator Skill

**What is skill-creator?**
It is a skill that guides the creation of effective skills, the packages that extend Claude's capabilities. Its original text survives as `references/skill-creator-original.md` in the skill-development skill of plugin-dev, a plugin in the GitHub repository anthropics/claude-plugins-official.

**Who is it for?**
Its description names users who want to create a new skill, or update an existing one, that adds specialized knowledge, workflows or tool integrations to Claude's capabilities.

**Can Claude take the creation steps in any order?**
No. The skill instructs Claude to go through the "Skill Creation Process" in order. A step may be skipped only if there is a clear reason why it is not applicable.

**How does it say skills manage context?**
They use progressive disclosure, a system with three loading levels. Metadata, which is the name and description at roughly 100 words, is always in context. The body of `SKILL.md`, the skill's required file, is under 5k words and loads when the skill triggers. Bundled resources come last and load as Claude needs them.

**What role does a `references/` directory play in that system?**
It is one kind of bundled resource. The directory holds documentation to be loaded into context as needed so that it informs Claude's process and thinking. Typical contents are database schemas, API documentation, domain knowledge, company policies and detailed workflow guides; the guide's examples include `references/finance.md` for financial schemas and `references/api_docs.md` for API specifications. The benefit is a lean SKILL.md, since Claude loads such a file only after determining that it is needed.